**Comparison: an Owner and a custom role with Owner access in Claude Enterprise**

Claude Enterprise now has two ways to hold an Owner's admin permissions. One is to be an Owner. The other, in beta, is to hold a custom role on which the Owner access setting has been turned on.

| Question | Owner | Custom role with Owner access |
|---|---|---|
| Does the person have an Owner's admin permissions? | Yes | Yes |
| Does a custom role govern their models, connectors, and features? | No, because Owners skip custom roles | Yes |

The second row explains why the setting exists. Until Owner access arrived, handing someone an Owner's admin permissions meant giving up custom-role control over what they used, and keeping that control meant withholding those permissions.

The right-hand column comes with conditions. An admin enables the setting on the Permissions tab of a role, found in Organization settings > Roles, and it reaches the people in that role's groups. It applies to members whose role is set to Custom. For someone who is currently an Owner, Anthropic advises adding them to the group first and changing their role afterward.

Owner access also stops short of the Primary Owner: whatever only the Primary Owner can do is outside what the setting covers.